# Questions about cost-code tags on Claude Code and Cowork sessions

*These answers concern the Compliance API's local session endpoints. They are available only to Claude Enterprise organizations, and coverage of some products is in beta. A local session is one that runs on a user's machine.*

**Who can tag a session, and which sessions qualify?**
Users set tags, a cost code being a typical one, on local Claude Code or Cowork sessions. The session must not be in a claude.ai project, and the organization must be a Claude Enterprise organization that is eligible for tags.

**Which endpoint do I call to read them?**
Any of the three local session endpoints works: list, retrieve, or messages. Each returns a `tags` object in the same format that a chat's `tags` object uses:

```json
"tags": {
  "cost_code": "CC-4410"
}
```

**My list request failed with a 503. Can one session cause that?**
Yes. When the API cannot read the tags of a single session, the entire request returns a 503 error. Retry the request with backoff.

**Will the Activity Feed tell me when someone retags a session?**
No. Tag changes on local sessions are not recorded in the Compliance API Activity Feed, so watching it will never surface them.

**Then how do I keep my copy of the tags fresh?**
Poll `GET /v1/compliance/apps/sessions/local` with the `updated_at.gte` filter and let consecutive windows overlap. Set each run's bound a few minutes before the start time of the previous run, not exactly at it. A bound placed at the exact previous time can permanently miss a session whose last call was still being indexed. Because overlap returns some sessions twice, deduplicate on `id`.